**I've always treated compaction as mandatory once a long Claude session fills its context. Is there really an alternative?**

There is. When a context window is cleared during a long task, consider starting Claude in a brand new context window rather than using compaction, where the harness condenses the existing context so work can carry on. Claude's latest models are extremely effective at discovering state from the local filesystem, so in some cases you might prefer to rely on that ability over compaction. Treat it as a choice to weigh per task, not a fixed rule. If you start fresh, be prescriptive about the first steps, for example by telling Claude to review `progress.txt`, `tests.json`, and the git logs.